**Storing Managed Agents vault secrets on Azure**

Operators of self-hosted Claude Managed Agents can keep vault credential secrets in an Azure key vault instead of the server's database. The server locates the key vault by URL, for example `https://my-vault.vault.azure.net`, and names its secrets under a reserved prefix, for example `cma-server-prod--`. In the settings file, these values are `vault_url` and `prefix` inside `secret_store`, and the section's `type` is `azure_key_vault`.

```yaml
secret_store:
  type: azure_key_vault
  vault_url: https://my-vault.vault.azure.net
  prefix: cma-server-prod--
```